An answer that gave the date June 27th, 2024 and the features released but skipped the names of the Usage, Cost and Rate Limits tabs still passed, because the gap was minor. Answers with added detail, a different format or slightly different words passed too, provided that they neither contradicted the reference Correct Answer nor omitted critical information. This substance-over-wording grading came from Claude 3.5 Sonnet, the judge model in the recorded end-to-end evaluation of a retrieval augmented generation (RAG) system in the Claude Cookbook guide "Retrieval augmented generation" of July 2, 2024.